**Q: Is there a way to let Claude send email without giving it my personal inbox?**

Yes. AgentMail, a plugin listed in the Claude marketplace, gives your agent an email address of its own, kept separate from your mailbox. According to its marketplace listing, the plugin lets the agent create inboxes, send and receive email, and automate email workflows. It can also create accounts with AgentID, which sets up accounts for the agent at third-party services and uses an AgentMail inbox as the agent's identity. Mail that the agent sends and receives goes through the agent's own address.